Backend developer Arjun keeps his project inside a Windows Subsystem for Linux (WSL) distribution and wants Claude Desktop on third-party (3P), which runs as a Windows app, to work on those files.

He has two ways to make them a workspace folder, a folder attached to a session for the agent to read and modify. One is to map the distribution's UNC path, `\\wsl$\<distro>` or `\\wsl.localhost\<distro>`, to a drive letter and attach the mapped drive, because raw UNC paths are not supported. The other is to copy the files to a local Windows folder and attach that. With a mapped drive, shell commands work only if it was mapped and reachable when the sandbox VM started; otherwise only file tools reach it until the sandbox next restarts.